Marcus needs to start reviewing a target company's contracts tonight, but the legal add-on his colleague mentioned isn't offered in his Claude account, because the firm's admin manages plugins and it isn't available yet. He assumes he has to wait.

He doesn't. The add-on is the Corporate Legal plugin for Claude Cowork, and it is optional. Its M&A skills, such as /diligence-issue-extraction and /tabular-review, are a starting point: they are already structured to walk a data room, pull the provisions that matter on a change of control, and cite each finding back to its document. Without the plugin, Marcus can skip that step and give Claude Cowork a plain prompt: read every document in the connected data room, categorize by type, extract the key provisions from the material contracts, flag the material issues, and draft a cited diligence summary.